**Claude Code just printed "spend limit reached · resets Nov 30, 4pm (America/Los_Angeles)". Who set this limit? I never configured one.**

Your gateway operator set it. The lowercase `spend limit reached` message appears when Claude Code connects through a Claude apps gateway and you have reached a spend cap that the gateway's operator configured.

```text
spend limit reached · resets Nov 30, 4pm (America/Los_Angeles)
```

The gateway now blocks your requests, and the block ends in one of two ways. Either the operator raises the cap, or the cap resets. The reset only helps if your cap is above $0. With a $0 cap, you stay blocked until the operator raises it.